**How one tool call becomes two Messages API requests**

The Claude Messages API accepts a conversation and returns the next message from Claude. A tool is a function that your code runs on Claude's behalf. When Claude decides to use one, it cannot finish its answer in a single exchange, because it needs the tool's output first. One answer therefore costs two requests, and your code is responsible for assembling the second out of the first response. This exchange is called a tool loop.

The opening request does two jobs: it defines the tool and it asks the question. Four top-level fields carry that content: `model`, `max_tokens`, `tools` and `messages`.

```json
{
  "model": "claude-opus-5-6",
  "max_tokens": 4096,
  "tools": [
    {
      "name": "get_weather",
      "description": "Get the weather forecast for a city.",
      "input_schema": {
        "type": "object",
        "properties": { "city": { "type": "string" } },
        "required": ["city"]
      }
    }
  ],
  "messages": [{ "role": "user", "content": "What should I pack for Lands End today?" }]
}
```

Each entry in `tools` has a `name`, a `description` and an `input_schema`. The schema is written in JSON Schema, and here it describes an object with one required string property, `city`.

What happens next depends on the response's `stop_reason`, the field that says why Claude stopped. A value of `tool_use` means that Claude has called a tool and another request is needed. A value of `end_turn` means that the loop is finished. The Messages API has other stop reasons too, but these two mark the path through a single tool call.